One stream is enough to see each thread of a workflow run get created, start running, go idle and terminate in Claude Managed Agents (beta). It is not enough to see what the agents say, since a thread's message events remain on that thread's own stream. A run here is the background execution of a program the agent wrote. Thread webhooks are sent for its threads as for any child thread. The events that reach the session's primary stream are `session.thread_created`, `session.thread_status_running`, `session.thread_status_idle` and `session.thread_status_terminated`.